**Showing status lines while an agent works**

To let users follow a Claude Fable 5.1 agent through a long tool-calling turn, take every `thinking` block that has content and display it as a status line. The blocks hold the model's between-call notes only if the request asks for them through `thinking.display`. For the notes together with summarized reasoning, use:

```json
"display": "summarized"
```

The value intended for the progress notes themselves is in beta, goes with the header `thinking-display-updates-2026-08-18`, and is written as:

```json
"display": "updates"
```